Tunnel change monitoring for an MCP tunnel in Claude Enterprise is a job that the organization does for itself. Anthropic uses a tunnel's certificate authority (CA) certificates to verify the server certificate of the organization's proxy, so the set of CAs determines which proxy Anthropic trusts. When that set changes, Anthropic does not email anyone. The organization therefore has to look for any CA on the tunnel that it did not add.